**How to connect self-hosted Managed Agents to AWS Secrets Manager with Docker Compose**

These steps make a self-hosted Claude Managed Agents server, running under Docker Compose, keep the secrets of new vault credentials in AWS Secrets Manager. A vault credential is a stored secret that agents use to reach a service.

**1. Configure the store.** Add a `secret_store` section to the settings file. The region says where the secrets go, and the prefix is the start of the names reserved for the server.

```yaml
secret_store:
  type: aws_secrets_manager
  region: us-east-1
  prefix: cma-server/prod/
```

**2. Grant access.** The server gets a single identity, limited to that prefix. In the `iam/` directory of the release archive, open `aws-secrets-manager-policy.json`, fill in its placeholders, and attach the policy to the identity that the server runs as. The server authenticates to AWS here in the same manner as for inference.

**3. Validate.** The `validate-store` command writes a test secret under the prefix, reads it back and deletes it, and it does not start the server. It needs the server's environment, so under Docker Compose it runs in the server's container:

```bash
docker compose exec cma-server /opt/cma-server/bin/linux_amd64/cma-server validate-store -config /etc/cma-server/config.yaml
```

On Arm, the directory in that path is `linux_arm64`. A server that runs directly on a host uses the shorter form, `./cma-server validate-store -config /etc/cma-server/config.yaml`.

**4. Read the result.** Success is a final line that says `pass` together with exit code `0`. The check belongs before the server's first start, and again each time the policy changes.